Read access to a Kubernetes namespace's Secrets is also read access to the CA key when a Claude Enterprise MCP tunnel is installed with the setup token option. The exposure comes from how the install begins: the setup component runs first and saves both its certificate authority (CA) and the server certificate in a Secret in that namespace. For an install named `mcp-tunnel`, the Secret is `mcp-tunnel`.